# Review of a Claude Tag tool-access plan

A teammate drafted this plan for giving Claude Tag (Claude in Slack channels) access to company tools after launch:

```text
1. Any developer installs the GitHub integration.
2. Use my own login for the wiki and the data warehouse.
3. Or make claude-wiki@ and claude-warehouse@ mailboxes.
4. Give each account admin rights.
5. Set up both tools in parallel, paste keys, save, scope later.
```

**Line 1.** Claude reaches GitHub through the Claude GitHub App, which only a GitHub organization owner can install. Link the GitHub organization, then grant repositories. Setup offers a skippable **Connect GitHub** step after workspace pairing when the app isn't installed.

**Line 2.** Outside GitHub, Claude should have its own account in each tool. That keeps its activity visible in the tool's logs and lets you revoke it without touching your access.

**Line 3.** One mailbox is enough. Create a single user such as `claude@yourcompany.example.com` in the email admin console; Claude keeps that address for every tool, and all its invitations and verification emails land there.

**Line 4.** Invite that address in the tool's member settings, complete the account from Claude's inbox with a password, and assign the narrowest role that does the job, read-only where offered. If a tool has service accounts, create one instead, scoped read-only or to the project.

**Line 5.** Take one tool end to end before the next. Sign in as Claude to create the key, then go to **Organization settings > Claude Tag**, **Claude's access**, **Claude's connectors**, click **Add**, and paste it. Scoping can't wait: a service's first credential from that tab is live in every workspace and channel once saved, so check its reach beforehand.